**Structured outputs on six 4-series models**

Structured outputs, which has Claude answer in JSON that matches a supplied schema, is a stable feature supported by six models of the 4 series. Four are Opus models: `claude-opus-4-8`, `claude-opus-4-7`, `claude-opus-4-6` and `claude-opus-4-5-20251101`. The other two are `claude-sonnet-4-6` and `claude-haiku-4-5-20251001`. The two 4.5 entries are the ones whose IDs end in a date.